An auto-repair chain's diagnostic helper runs on Claude, and a newly formed review group needs to open the conversation records and case files in the chain's Amazon S3 bucket. The cloud engineer's first idea is to edit the deployed template.

No edit is needed. With customer-owned storage for Enterprise Frontier Safeguards (EFS, in beta), nothing that the setup file creates has to change. Read access to Transcripts and Safety Cases goes into the IAM policies of your own users:

- `s3:GetObject` under `transcripts/`, `review-cases/`, `review-responses/`, `review-summaries/` and `review-notices/`
- `s3:ListBucket` on the bucket, limited to those prefixes by an `s3:prefix` condition
- `kms:Decrypt` on the bucket's key

A bucket-wide grant would be quicker to write, but it is the wrong choice: S3 access shouldn't extend to any other prefix.